Every time Lucía starts a new conversation in Claude, the model she picked earlier has been replaced, and she has taken to reselecting it by hand. She files a bug with her university department's administrator, who wonders whether it is a bug at all.

It may be a deliberate setting, and the Claude Compliance API activity feed can show that. The `org_model_default_updated` activity, returned by `GET /v1/compliance/activities`, records an administrator changing an organization or role default model. Its boolean `override_user_selection` field says whether that default is enforced as a fixed default. When the value is `true`, members' own model selections are reset at the start of each new conversation, which matches Lucía's symptom. When it is `false`, the default is not enforced that way.

The administrator filters with `activity_types[]=org_model_default_updated`, then checks `principal_type` and `principal_id` to see whether the change covers the whole organization or Lucía's role.